# Forum thread: nightly Batches job fails on Claude Mythos 5.2

**Question.** Our nightly tagging job uses Batches on the Claude API. It ran on Opus 4.7 with `thinking: {type: "disabled"}` and forced our tagging tool by name. After pointing it at Claude Mythos 5.2, everything is a 400, even a one-line test message. Where do I begin?

**Accepted answer.** You have three separate problems, and the order matters.

Start with the one-line test, because its payload is probably fine. Mythos 5/5.1/5.2 and Fable 5/5.1/5.2 require 30 days of data retention. If your organization or workspace is on zero data retention (ZDR), or on any period under 30 days, all requests return `400 invalid_request_error` with "In order to access this model, your organization or workspace must have data retention enabled." Look at the retention configuration before touching the body. ZDR is possible only when Anthropic expressly authorizes it.

Next, delete the `thinking` parameter. Opus 4.8 and Opus 4.7 accept an explicit `disabled`, while the Fable and Mythos models above reject it whatever the effort level.

Third comes the forced tool. `tool_choice: {type: "tool", name: ...}` and `tool_choice: {type: "any"}` both return `tool_choice: type "tool" and "any" are not supported for this model.` The affected models are Claude Fable 5.2 and 5.1, Claude Mythos 5.2 and 5.1, Claude Opus 5.6 and 5.5, and Claude Sonnet 5.6 and 5.5. Batches gives no exemption, and neither does `count_tokens`.

**Follow-up.** How do I still get tags back?

**Reply.** Send this and instruct the model in the prompt to call the tagging tool:

```json
{"tool_choice": {"type": "auto"}}
```

Add `strict: true` so the arguments are schema-valid. Structured outputs are the alternative.